Imagine that you exported an API key or a base URL in a shell earlier in the day, and you now use the same shell to upgrade self-hosted Claude Managed Agents on Docker Compose. Compose would forward those values to the server, which would apply them to model calls. To prevent that, clear `ANTHROPIC_BASE_URL`, `ANTHROPIC_API_KEY`, and `ANTHROPIC_AUTH_TOKEN` in the Compose terminal:

```bash
unset ANTHROPIC_BASE_URL ANTHROPIC_API_KEY ANTHROPIC_AUTH_TOKEN
```